Gabriel manages a team shipping a customer-reply feature on the Claude API for a furniture retailer. An engineer has asked for extra days to build automated checks for the prompt, and Gabriel wants to know what the delay buys, since the current habit is to fix whatever customers report.

The engineer is proposing a prompt evaluation pipeline, which scores a prompt with objective metrics so the team can iterate on it. The cost is real: it requires more upfront investment in time and testing infrastructure than trying the prompt once or a few times. That investment pays off in the reliability and robustness of the final application.

Its goal is to catch problems during development rather than after users encounter them, which reverses the order in which Gabriel's team currently learns about faults.